**Q: Which ad, analytics and social platforms can Windsor.ai pull into Claude?**

The Windsor.ai plugin listing in the Claude marketplace names the following as data that can be queried. For advertising, it lists Meta Ads (Facebook Ads), Google Ads, TikTok Ads, LinkedIn Ads, Microsoft Ads (Bing) and Amazon Ads. Other Google products on the list are Google Analytics 4, Google Search Console, Google Business Profile and Google Merchant Center. The social and video platforms include Instagram, Facebook Pages, YouTube, TikTok, LinkedIn Pages, Pinterest and Snapchat. These names are a sample, since the listing claims 350+ sources in total.